Developers who want Claude to pass correctly typed arguments to their functions need the model's tool inputs to conform to the JSON Schema they wrote for each tool. The Claude API provides this through one setting on the tool definition, `strict: true`. The feature it enables is called strict tool use, and its job is to validate tool parameters against the schema.